**`anthropic-skills`: a reserved name in Claude Code**

`anthropic-skills` is a name that Claude Code reserves for skills synced from claude.ai, and the reservation extends to any name starting with `anthropic-skills:`. Claude Code doesn't load an item that uses such a name. The rule covers:

* a skill folder
* a frontmatter `name`
* a file or subfolder in `.claude/commands/`
* a saved workflow

Before v2.1.282, Claude Code loaded skills and commands with these names.